Lucía's MCP connector for a bookkeeping service came back from the Claude directory without approval. She has started rewriting the description at random, hoping to fix whatever the objection was.

The reasons are already written down. In the Claude directory developer portal at claude.ai/directory/manage, the card at the top of the connector's page shows the status. If it reads **Changes requested**, Anthropic left a note: she selects **View feedback** on the card, addresses the note, and resubmits. If it reads **Not approved**, Anthropic's notes say why, and **View feedback** opens them as well. She can then edit the listing and resubmit.

Under both statuses the next action is hers, and both allow another submission.